**Knowing when all project tag keys have been read**

Code that collects every project tag key from the Claude Admin API needs both the keys on each page and a signal for when to stop. List Project Tag Keys (beta, eligible Claude Enterprise organizations) supplies the keys, most recent first, as `BetaProjectTagKey` objects in an array called `data`. The stop signal is a `null` in the field `next_page`. Until then, that field holds an opaque cursor, which the caller sends as `page` in the next `GET /v1/organizations/apps/project_tag_keys` request.